**I'm new to Claude Managed Agents. My agent's turn hit a stop, yet the thread still says `running` and runtime keeps adding up. Shouldn't everything halt?**

With async tools (beta), the agent makes its tool calls from scripts, and most stops leave those scripts open. A stop is something like a refusal, a `billing_error`, or the tool use limit. The scripts continue afterward with no time limit. While they work, the thread remains `running`, and that is why runtime accrues.

To end them, interrupt the agent: the server then ends the scripts and closes their open calls. The budget is handled differently, since at the budget the server ends some scripts on its own.